**What to put behind a Connect to Claude button**

For a **Connect to Claude** button, an onboarding email or a page of product documentation, a developer needs a URL that leads people to their connector. Both connector types have one. If the MCP server is not in Anthropic's directory, it is a custom connector: people can enter its URL by hand, or the developer can share an install link. If the server is listed as a directory connector, the URL to share is its directory link.